**When `remaining` should change**

`remaining`, the carried-over amount in a `task_budget`, is not a per-request counter. After client-side compaction it equals `total` minus a spent-token figure that your code tracks. Update that figure only when the client replaces the message history by compacting or rewriting it, and do not decrement `remaining` on each request. A task budget is an advisory token allowance for an agentic loop on the Claude API. It is available in beta with the `task-budgets-2026-03-13` header on supported models such as `claude-opus-5-6`.